**Change record: a temporary spend limit for one Claude Enterprise member**

*Reason.* An analyst needs a different Claude spend limit for a quarter-end project. Her limit currently comes from her seat tier, and changing the tier would affect her colleagues.

*Change.* Create a per-user override through the Spend Limits API with `POST /v1/organizations/spend_limits`. An override pins the member to a specific limit, regardless of any group, seat tier or organization-wide limit that she would otherwise inherit. Her effective row then reports `source` as `user`.

*Access.* The Enterprise Admin API key must carry `write:spend_limits` for the `POST` and for the later `DELETE`. The verification step is a `GET`, so it needs `read:spend_limits`.

*Verification.* Run this Python SDK script, which uses the beta organization namespace and reads the Admin API key from `ANTHROPIC_API_KEY`:

```python
client = anthropic.Anthropic()

effective_limits = client.beta.organization.spend_limits.effective.list(limit=20)

for effective_limit in effective_limits:
    scope = effective_limit.scope
    if scope.type == "user":
        amount = effective_limit.amount or "unlimited"
        print(f"{scope.user_id}: {effective_limit.period_to_date_spend} of {amount}")
```

Each line shows a user ID, that member's spend so far in the month and the effective limit, or the word "unlimited" when the amount is null. Amounts are in minor units of the billing currency, which means cents for USD. Find the analyst's line and confirm the new figure.

*Rollback.* When the project ends, call `DELETE /v1/organizations/spend_limits/{spend_limit_id}`. She returns to the limit that she inherits.

*Risk.* Deleting an override does not always tighten spending. A member with no limit to inherit becomes unlimited after the deletion. Before the rollback, confirm that her seat tier limit, a group limit or the organization default still exists, and run the script again afterward.